A Slack workspace administrator reviewing a Claude remote session transcript labeled every Slack account in it as an employee, then found an integration in his list of people. The explanation lies in how Anthropic's Compliance API describes senders. In the Retrieve remote session messages response, a `poll_event` delivery (an event delivered to the session) can have a `sender` with `type` `slack_user` and a `user_id`, which is the account's Slack user ID.

That type means a Slack user account. It is usually a person, but an app's bot user has such an account too, so `slack_user` alone does not prove a human sent the event. A second caution applies to edits and deletions: there the `slack_user` sender is the message's author. He should read it as the author's account and not as a record of who performed the change.